Victoria Mehta's company runs Claude Code through Amazon Bedrock, and she wants auto mode to understand her project without spelling out every detail of the environment by hand. She isn't sure a setup helper even exists for Bedrock users.

It does as of Claude Code 2.1.304, which added a guided setup for this purpose. She runs it inside a session:

```
/auto-mode-setup
```

The command reads her project and her recent sessions and uses them to teach auto mode about her environment. Bedrock is covered: the release says the setup is now also available on Bedrock, Vertex, Foundry, the Claude apps gateway, and sessions with telemetry disabled. A colleague on Vertex, or one who has turned telemetry off, can run the same command.